# How to serve a Claude Code plugin from a local tool

When a program on the user's machine builds a plugin directory, as an IDE does when it renders a plugin for the selected toolchain, list the plugin in the marketplace's `marketplace.json` with a `command` source. Claude Code executes the command on install, on update, and once each session, which keeps users on the tool's current output without reinstalling.

1. **Have the tool print the path.** Stdout must contain exactly one line, the plugin directory's absolute path, and the command must exit 0 within the timeout. Finish writing the plugin before exiting. The path may change between runs.

2. **Make the command findable.** It runs through `sh` (`cmd.exe` on Windows) starting in the user's home directory, so use an absolute path or something on `PATH`.

3. **Write the entry.**

```json
{
  "name": "formatter",
  "source": {
    "source": "command",
    "command": "my-tool claude-plugin-path",
    "timeout": 120
  }
}
```

   Keep `command` to printable ASCII, 500 characters or fewer, without four or more spaces in a row. `timeout` is whole seconds from 1 to 600 and defaults to 60. `mode` is `copy` (the default, which copies the directory into the plugin cache) or `link` (which loads it in place and is refused on Windows).

4. **Check the directory.** Its top level needs plugin content such as `.claude-plugin/`, `skills/`, `commands/`, `agents/`, or `hooks/`. It can't be the directory Claude Code started in or a parent of it, nor a UNC path on Windows. Copy mode rejects anything above 256 MiB or 20,000 entries.

A non-zero exit, a timeout overrun, or any output besides one absolute path fails the install or update.